The judge described in the Claude Code Migration Kit's 00b judge-setup prompt, a harness that compares a migrated codebase with its original, must run against both implementations through the same external interface. The prompt lists CLI, HTTP, file I/O and exported API as such interfaces and forbids going through source-language internals. Its reasoning is that a test importing an internal function dies with the old language and can't see the new code, so it can't judge anything.